**Code review: a revoke helper for Sign in with Claude**

This Python helper, built on `httpx`, is meant to remove a user from an app that uses Sign in with Claude.

```python
import httpx

def ban_user(refresh_token, assertion):
    response = httpx.post(
        "https://auth.claude.com/v1/oauth/revoke",
        json={
            "token": refresh_token,
            "client_id": "clid_01ABcDeFgHiJkLmNoPqRsTuV",
            "client_assertion_type": "urn:ietf:params:oauth:client-assertion-type:jwt-bearer",
            "client_assertion": assertion,
        },
        timeout=10,
    )
    if not response.is_success:
        raise RuntimeError(f"Revoke failed: {response.json()}")
```

**Request shape: correct.** The JSON body has `token`, `client_id` and client authentication through `client_assertion_type` and `client_assertion`. Callers must pass the user's newest refresh token.

**Error handling: change.** The exception embeds the whole response body, which can end up in logs. Report `response.status_code` and the body's `error` code only.

**Name: misleading.** Revoking ends the sign-in connection, the lasting link that gives the app new ID tokens without another sign-in. It bans nobody: the user's `sub` (their identifier claim in the ID token) is unchanged, and signing in still works. A real ban requires the app to block that `sub`.

**Timing: document it.** Only the refresh token fails at once. The access token can take a few minutes to stop, and the ID token is good until it expires 10 minutes after it was issued. These timings are the same whether the app or the user unlinks.

**Reversibility: warn callers.** No undo exists. The user would need to sign in and approve offline access, the permission that lets the app keep its access, and that yields a new connection.

**Stability: note it.** Signing in with Claude is prerelease software offered as a Beta Service. The endpoint, its parameters and its behavior may change during the beta, and production use might not be appropriate.